The collaborative annotation workflow of the view-pdf skill, in Anthropic's pdf-viewer plugin, gives Claude six steps. Claude opens the document with `display_pdf`, then runs `get_text` on the relevant page range to understand the content. It proposes a batch of annotations, describing what it will mark. On approval it applies them with `add_annotations` plus `get_screenshot`. It then shows the result, asks for edits and iterates. When the work is done, it reminds the user that the annotated PDF can be downloaded from the viewer toolbar.